**Reports trail behind project tag edits**

Reports in a Claude organization take some hours to reflect a change to a project tag, including a change made with the beta project tag endpoints of the Claude Admin API. In that window, usage that happened after the edit may be filed under the value the project had before, or under no value. The reports usually fix this themselves within 1 or 2 days.